**Capability access option**

Capability access is a setting on the Capabilities tab, shown when creating or editing a custom role on a Claude Enterprise plan. It can grant the role every capability at once instead of requiring individual toggles. "All capabilities" grants everything, including capabilities in beta and research preview. "All generally available" grants every generally available capability. A feature that is disabled at the organization level stays unavailable regardless, because no custom role can grant access to it.